Two companies can both run Claude on Google Cloud, both offer customers Enterprise Frontier Safeguards (EFS), and still have different models to choose from. One might pick Claude Opus 4.8 from the same 16 models that the Claude API supports, while the other has only Claude Fable 5, 5.1 and 5.2. Each uses the Messages API in beta, with safety data in a bucket held by the company or the customer. The first is on Claude Models on Google Cloud (Anthropic managed), and the second is on the Google managed offering.